`UserProfileActionURL` is the object that the Claude API returns from the Create Action URL endpoint, `POST /v1/user_profiles/{user_profile_id}/action_urls`. It represents a URL to give to the person who takes the requested action. The object has three fields. `type` is always `user_profile_action_url`, `expires_at` states when the URL stops working, and `url` holds the link, which anyone who has it can open until that time.